A "moat narrative," as the Scale stage chapter of Anthropic's Founder's Playbook describes it, is a one-page document meant to inform a startup's product marketing. It tells the story of how the company's data flywheel works, how long that flywheel has been spinning, and why a well-resourced competitor starting today couldn't replicate it in under two years. The flywheel is the cycle in which product improvements drive more usage, usage creates more feedback, and feedback drives further improvement. The guide recommends asking Claude to help draft the document.